**Cowork's built-in browser setting**

The built-in browser is a browser inside the Claude desktop app that Claude uses to open websites in Cowork. On Team and Enterprise plans where **Chat** and **Cowork** are separate options, owners control it in **Organization settings > Capabilities**. Team plans have it on by default. Enterprise plans have it on by default too, unless the owner has turned it off. Organizations that have enabled HIPAA should check Unified Claude Coverage for HIPAA customers for its availability.